An engineer at a wealth management firm has read about Anthropic's finance add-ons for Claude. Before recommending them to colleagues, she wants to read the actual files herself and see what they contain, not rely on a description.

She can do that, because Anthropic publishes its financial services plugins for Claude as open source. Anthropic's guide to Claude for the financial industry lists an "Open-source financial services plugins repository" among its resources and describes it as the GitHub repo where Anthropic publishes the finance plugins that the guide covers. Plugins are one part of the Claude ecosystem for financial services, alongside connectors, partner MCP apps and ten pre-built agent roles.

Her route is to open that GitHub repository to read the plugins. When she is ready to set them up, the finance tutorials on Claude.com include step-by-step guidance on installing the financial services plugins.